**Which date suffix is current?**

*Code samples for Claude's code execution tool show `code_execution_` followed by different dates. Are some of them dead, and which one is the most recent?*

Three of them are current: `code_execution_20250825`, `code_execution_20260120` and `code_execution_20260521`. The last one, `code_execution_20260521`, is the latest. These strings are the tool's `type` value, and each version builds on the one before it. A sample that uses `code_execution_20250522` is showing the legacy, Python-only version.

In Python, the newest version is declared like this:

```python
tools=[{"type": "code_execution_20260521", "name": "code_execution"}]
```

Every supported model accepts all three current types. Claude Haiku 4.5 is a special case: programmatic tool calling and REPL state persistence aren't available there, so the two newer versions behave like `code_execution_20250825` on that model.